# Briefing: HR Plugin Connector Categories Without a Pre-Configured Server

**Subject.** The HR plugin (`human-resources`) in Anthropic's knowledge-work-plugins GitHub repository helps with recruiting, onboarding, performance management, policy guidance and compensation analysis. Its commands work standalone and get, in the plugin's word, "supercharged" with MCP (Model Context Protocol) connectors.

**Scope of the connectors.** Seven categories are defined, and each has a placeholder that plugin files use for the connected tool. They are `~~ATS` for the applicant tracking system, `~~calendar` for calendar, `~~chat` for chat, `~~email` for email, `~~HRIS` for the human resources information system, `~~knowledge base` for the knowledge base and `~~compensation data` for compensation data.

**Main finding.** Three of the seven come with no pre-configured MCP server: ATS, HRIS and compensation data. For these the plugin lists other options only. The remaining four categories (calendar, chat, email and knowledge base) each have at least one included server.

**HRIS.** Four products are named as options for `~~HRIS`, namely Workday, BambooHR, Rippling and Gusto. None of them is an included server.

**Compensation data.** Three products are named for `~~compensation data`, and they are Pave, Radford and Levels.fyi. Here too the plugin includes no server.

**Practical consequence.** A team that wants `~~HRIS`, `~~ATS` or `~~compensation data` to refer to a real system has to connect a tool in that category itself, since the plugin supplies no included server for any of the three.